**I've always had to export PuTTY keys by hand before OpenSSH would take them. Is that still required for SSH remote sessions in Claude Desktop on Windows?**

Not always. `ssh` still doesn't read `.ppk` files, but when a connection's identity file in the app is a `.ppk` file, Claude Desktop 18.35363.0 or later gives `ssh` a copy in OpenSSH format. The exception is a file that keeps the host on Claude Desktop's built-in SSH client.

You still export manually on versions before 18.35363.0, when only `~/.ssh/config` names the file, or when the key has no passphrase and its file is on a network share, on a different drive from the application-data directory, or encrypted by Windows.